Workload Identity Federation is the Claude API authentication method for code that runs in CI or on a server with an identity provider. On a developer's own computer the choice is different: the developer signs in with the CLI.

```bash
ant auth login
```

Either route also serves developers who write direct HTTP requests, since both can produce an access token. That token is sent to the Claude API as `Authorization: Bearer <token>`.